A quiz app developer, Sofia, needs just the letter of a multiple-choice answer and has been trimming explanatory sentences off each reply.

Prefill in the Claude Messages API (beta `POST /v1/messages`) constrains the output. When the `messages` input ends with an `assistant` turn, the response `content` continues directly from that turn:

```json
[
  {"role": "user", "content": "What's the Greek name for Sun? (A) Sol (B) Helios (C) Sun"},
  {"role": "assistant", "content": "The best answer is ("}
]
```

The response `content` might then be:

```json
[{"type": "text", "text": "B)"}]
```

This works only on models that support prefill. On models that don't, creating a message that ends with a partial `assistant` response returns a 400 error, so Sofia has to confirm support for the model she calls before relying on it.